**Write and connect permissions in a corporate launcher's macOS sandbox**

The sandbox that an organization's launcher puts around Claude Code for Claude Desktop on 3P must allow, as a minimum, writing to:

- the project folder
- `~/.claude`
- `~/.claude.json`, with its `.lock` and `.tmp.*` files
- `$TMPDIR`
- `/private/tmp/claude-<uid>/`
- `/private/tmp/claude-*-cwd`

Its connect rules must permit two destinations: the organization's gateway, and `/private/var/run/mDNSResponder`, which is used to look up the gateway's name. These rules supplement Apple's `bsd.sb` profile and `process-fork`.